**Comparison: how asset-comps treats early, failed and marketed-elsewhere programs**

In the enumeration phase of asset-comps, a skill in Anthropic's anthropics/life-sciences repository, every competitor of the subject drug asset receives a threat level from 1 (highest research priority) to 4. The general rule assigns the highest level that the competitor's target, mechanism class or stage reaches. Being "ahead of the subject asset" counts only for programs with the same target or mechanism class.

| Program | Level | Depth of research |
|---|---|---|
| Active, same target, any stage | 1 | Exhaustive |
| Phase I, not same target | 3 | Brief coverage |
| Early adjacent mechanism | 3 | Brief coverage |
| Preclinical, not same target | 4 | Catalog only, minimal |
| Withdrawn or failed | 4 | Catalog only, minimal |
| Withdrawn or failed, failure bears directly on the subject asset | 2 | Moderate |

Withdrawn, discontinued and failed programs are the exception to the general rule. Whatever their target or stage, they are never Level 1, so a discontinued same-target program ranks below an active one.

Stage is also read narrowly. Alongside the drug name, company or sponsor, target, mechanism class and category, each record holds the development stage in the subject asset's indication and region, with its source. A higher stage elsewhere is recorded separately, so a drug marketed in another indication or region but in Phase II here reads as Phase II.

All competitors, including Level 4 entries, go into `waypoints/enumeration.json` in the `<workdir>/waypoints` directory, using the schema in `waypoint-schemas.md`. The skill tells Claude to checkpoint with the user before Phase 2 and to set `current_phase="research"` in `waypoints/progress.json` only after the user continues.